After a hackathon ends, Lucía tries to tear down the workspace she created for it, and Terraform refuses. Nothing in her configuration mentions protection, so the refusal surprises her.

The cause is `deletion_protection`, an argument of the `anthropic_beta_workspace` resource in the Anthropic Terraform provider (public beta). It defaults to `true`, so it is on even when it is not written. While it is on, Terraform refuses to destroy or replace the workspace, and either of those actions archives it.

Removing the workspace takes two steps, in order. Lucía first sets the argument to `false` and applies that change:

```terraform
resource "anthropic_beta_workspace" "example_beta_workspace" {
  name                = "Workspace Name"
  deletion_protection = false
}
```

Only after that apply does she destroy the workspace. Replacing it would need the same first step.